The cold-start-interview skill of Anthropic's ai-governance-legal plugin includes example wording for a user whose Google Drive is not connected. In Claude Cowork, the path it gives is Settings → Connectors → Add → Google Drive → sign in. In Claude Code, the user adds the Drive MCP to their config or uses `/mcp`. Drive is optional, since policies and assessments can be pasted in directly. With it connected, the policy-monitor skill can crawl the folder of AI impact assessments (AIAs) automatically.